**Q: My service isn't written in Python. How would I call Voyage for embeddings over plain HTTP?**

Send a POST request to Voyage AI's embedding endpoint, `https://api.voyageai.com/v1/embeddings`, with your API key in the request header. The embeddings guide in Anthropic's Claude Cookbooks shows it with `curl`:

```bash
curl https://api.voyageai.com/v1/embeddings \
  -H "Content-Type: application/json" \
  -H "Authorization: Bearer $VOYAGE_API_KEY" \
  -d '{
    "input": ["Sample text 1", "Sample text 2"],
    "model": "voyage-2"
  }'
```

The body is a JSON object. `input` accepts either a single text string or a list of strings, and `model` names the model. Three further arguments are optional: `input_type`, `truncation` and `encoding_format`.